**Running and building a TypeScript MCP App**

Starting the server of a manually configured MCP App means executing a TypeScript file, and `tsx` does that job through the command `npx tsx server.ts`. Producing the bundled UI takes `vite build`. ES module syntax in this Model Context Protocol project is switched on by setting `"type"` to `"module"`. All three are declared in `package.json`, where the two commands are the scripts named `serve` and `build`.

```json
{
  "type": "module",
  "scripts": { "build": "vite build", "serve": "npx tsx server.ts" }
}
```